Retyping the same password for the third time did nothing for a developer at an auction-house cataloging service. Her self-hosted Claude Managed Agents server couldn't log in to the mailbox meant for risk detection alerts, and she assumed that every login failure came down to credentials. The server distinguishes two cases:

- `the server answered 535` points at the credentials. Fix `mail.username` or the password, which is set in `CMA_MAIL__PASSWORD`.
- `the server offers no sign-in form this sender can use` points at the mail server. Turn on `PLAIN` or `LOGIN` sign-in there.

Her log had the second message, so the change belonged on the mail server, where she asked the administrator to enable one of those two sign-in forms. The server log and the `check-mail` command both show these messages. After either fix, she restarts the Managed Agents server.